**Q: Doesn't Anthropic issue the TLS certificate for an MCP tunnel's proxy? I keep looking for a download button.**

You generate it yourself. In an MCP tunnel (research preview on Claude Platform), the proxy terminates inner TLS, and the certificate it uses is signed by a certificate authority (CA) under your control. The quickstart creates both the CA and the server certificate with OpenSSL.

The files then go to different places. The Claude Console gets the CA certificate, `data/ca.crt`, via **Add certificate** on the tunnel detail page. The proxy gets the server certificate and its key, referenced in its config:

```yaml
tls:
  cert_file: /data/tls.crt
  key_file: /data/tls.key
```